Most approvals in a bus fleet maintenance scheduler go through, but now and then one fails with status 400, although the ID was copied straight from the server's list of pending calls. The handler fires the moment a helper agent reports that it is waiting.

Event order explains the failures. On the primary stream of a Claude Managed Agents session (the session-level stream; beta, header `managed-agents-2026-04-01`), a subagent's `session.thread_status_idle` event can arrive before the `agent.tool_use`, `agent.mcp_tool_use` or `agent.custom_tool_use` events that its `stop_reason.event_ids` lists. A `user.tool_confirmation` sent for a call whose event hasn't arrived yet can return a 400 error.

So the ID is valid and the reply is early. The fix is to trigger on the call instead of the idle event: answer each call whose `evaluated_permission` is `ask` when its own event arrives on the primary stream.